**Worked example: from a fresh clone to an agent that looks things up**

Priya wants to try the Agent SDK Workshop (anthropics/agent-sdk-workshop), which is built on the Claude Agent SDK for Python. She has Python 3.10 or later and an Anthropic API key. After cloning the repository and entering its directory, she installs the dependencies and creates her environment file:

```bash
pip install -r requirements.txt
cp .env.example .env
```

She edits `.env` so that her key follows `ANTHROPIC_API_KEY=`. Next she verifies the setup and launches the first exercise (on Windows, these commands would take a `python` prefix):

```bash
./workshop check
./workshop demo
```

That second command runs the guided demo agent. The guided demo is Part 1 of the workshop: a single agent attempts a single task four times, in stages 0 through 3, and Priya changes one switch in `config.py` between attempts. Her first run is stage 0, with all toggles off. The agent has only `system_prompt` to work from, so it chats without tools or state.

Curious about what the model actually received, she asks for the full context that the SDK sends:

```bash
./workshop demo --show-prompt
```

For stage 1, Priya opens `config.py`, turns on `ENABLE_TOOLS` and runs `./workshop demo` again. The toggle uses two SDK primitives, `@tool` and `mcp_servers`, and the agent can now look things up while doing the same job as before.